`hosting/server.py`, the FastAPI server that fronts the Python Claude Agent SDK agent in the Claude Cookbook recipe "Hosting your agent", has no auth, and its docstring says so loudly. The server checks that the `session_id` has a valid format and otherwise trusts whoever is calling. Authentication is left to the gateway, the component that sits between the caller and the agent container. Tier 3 of the recipe, the Kubernetes deployment, shows where that gateway goes.